**Shift handoff: an Owner's claude.ai account may have been taken over**

*Organization:* Claude Enterprise. *Tunnel:* a research preview MCP tunnel whose page shows a **Beta token**. The same steps hold when the page says "Use connect tokens for this tunnel."

**What we know.** One of our Owners entered a password on a phishing page. Going through the exposure, we also can't rule out that the tunnel's Beta token was copied. For this kind of tunnel the leak cases add up: every case that applies gets followed, so we have two to work through.

**Done: the Beta token case**

- We looked for **Revoke** and there is none, because a Beta token doesn't have that option. A second Owner rotated it instead. Rotation disconnects the tunnel clients that use the token, which explains the disconnects on this shift.
- The same Owner contacted our Anthropic account team. That contact is a required part of the response to a possibly exposed Beta token, in addition to the rotation.

**Done: the first step of the account case**

- On the **Tunnels** page, under **Tunnels API**, the Owner opened **Manage keys** and revoked each active key. We have no sign that a key leaked, but a possibly exposed Owner's account triggers this step, as would a possibly exposed cluster, host or Tunnels API key.

**Next shift**

1. Follow the procedure for a compromised MCP tunnel. With the keys revoked, this is the next step for an exposed cluster, host or Owner's account.
2. No separate ticket is needed for checking each tunnel, since the compromise procedure includes that check.
3. If evidence shows that a Tunnels API key could be exposed too, keep the order: the compromise procedure first, then the exposed-key case.